**What clears old Sealed Safety Data from your Google Cloud bucket?**

Suppose you connected a Google Cloud Storage bucket for Enterprise Frontier Safeguards (EFS), which is in beta, and you notice that older objects of Sealed Safety Data have gone. That's expected with customer-owned storage. Once an object's age passes 28 days it's deleted, and permanent removal follows no sooner than one day afterward. The mechanism behind both steps sits on the bucket itself: its lifecycle rules.